**Q: I copied my join options from a Client View page into a Component View page of the Zoom Meeting SDK for Web. The password field has the same name in both, doesn't it? The join fails with a password error though the password is right.**

No, the two views spell the field differently. The Zoom plugin's troubleshooting guide in Anthropic's knowledge-work-plugins repository notes that Client View, which joins through `ZoomMtg.join()`, expects `passWord` with a capital W, while Component View, which joins through `client.join()`, expects lowercase `password`. With the wrong spelling, the join fails with a password error even when the password itself is correct.

```javascript
// Client View - capital W
ZoomMtg.join({
  passWord: 'meeting123',  // Capital W!
});

// Component View - lowercase
client.join({
  password: 'meeting123',  // lowercase!
});
```